# Runbook: Smoke-Testing the Claude API Token Exchange After an EKS Deploy

Run this check after changing a Pod spec or a federation rule. It exercises Workload Identity Federation (WIF), the exchange of the pod's projected Kubernetes token for a Claude API access token, without involving application code.

**Step 1. Work inside the pod.** The projected-token path exists only there. The commands assume that the Pod spec sets the environment variables used below.

**Step 2. Post the token.** The file's contents go in `assertion`, alongside the JWT bearer grant type and four IDs:

```bash
JWT=$(cat "$ANTHROPIC_IDENTITY_TOKEN_FILE")

curl -sS https://api.anthropic.com/v1/oauth/token \
  -H "content-type: application/json" \
  -d @- <<JSON
{
  "grant_type": "urn:ietf:params:oauth:grant-type:jwt-bearer",
  "assertion": "$JWT",
  "federation_rule_id": "$ANTHROPIC_FEDERATION_RULE_ID",
  "organization_id": "$ANTHROPIC_ORGANIZATION_ID",
  "service_account_id": "$ANTHROPIC_SERVICE_ACCOUNT_ID",
  "workspace_id": "$ANTHROPIC_WORKSPACE_ID"
}
JSON
```

**Step 3. Read the result.**

| Response | Meaning | Next action |
|---|---|---|
| `access_token` beginning `sk-ant-oat01-`, plus `expires_in` (seconds) | The exchange worked | None |
| `401` `authentication_error`, message `Authentication failed` | The exchange was denied | Go to step 4 |

**Step 4. Look up the reason.** That error response is opaque. Open the authentication history page in the Claude Console at `platform.claude.com/keys/workload-identity?tab=history`, which shows the deny reason.

**Step 5. Suspect the audience first.** On EKS, the leading cause is a token whose `aud` claim doesn't match the federation rule. Confirm that the file you posted comes from a projection like this one, and that it is not the `sts.amazonaws.com` token injected by IAM roles for service accounts (IRSA):

```yaml
- serviceAccountToken:
    audience: https://api.anthropic.com
    expirationSeconds: 600
    path: token
```